Republishing is how a Claude Cowork live artifact gets changed. Live artifacts, made in Cowork before August 19, 2026, can't be edited in place. To republish one, open the live artifact, click "Share," and choose to republish it as a new artifact. The result can then be edited like any other Claude artifact. These steps may look different in the new Claude experience, which combines chat and Cowork.